SEP-2148, "MCP Contributor Ladder" (created 2026-01-15), established a formal contributor ladder for the Model Context Protocol (MCP) project. The ladder defines roles, the responsibilities attached to them and the criteria for advancing, covering the range from first-time contributor through Core Maintainer. Its pathways are transparent so that community members can understand how to grow their involvement and influence in the project. The SEP has Final status and records the design as it was accepted.